**Getting more test cases for a prompt template**

When a few synthetic inputs are not enough for a Claude prompt template, the code that produced them can be repeated in a loop, with Claude making up new variable values through the Claude API. A second option is to revise the plan that Claude wrote about the variables, held in the notebook's Python variable `planning_text` and wrapped in `<planning>` tags. Both suggestions, looping the generation code and editing the planning more, come from the Claude Cookbook's synthetic test data recipe of August 2024.